A deputy general counsel wants every review of a new AI system to look like the one her team already wrote and liked, with the same headings in the same order. She wonders whether a generated document will follow her format or some generic one.

The aia-generation skill in the ai-governance-legal plugin (GitHub repository anthropics/claude-for-legal) puts her format first. In Step 4, "Write the assessment", it tells Claude to write the AI impact assessment (AIA) using the seed structure stored in `~/.claude/plugins/config/claude-for-legal/ai-governance-legal/CLAUDE.md`. That structure is the house style learned from the team's seed impact assessment during the plugin's cold-start interview.

The skill also carries a built-in default template, but it is a fallback. Claude is told to use it only if no seed structure was captured. If her reference assessment was captured, her layout governs the draft.